Linked billing, in beta on the Claude API, works with 20 models when a customer's Claude organization pays for an app's usage:

- Fable: `claude-fable-5-2`, `claude-fable-5-1`, `claude-fable-5`
- Mythos: `claude-mythos-5-2`, `claude-mythos-5-1`, `claude-mythos-5`, `claude-mythos-preview`
- Opus: `claude-opus-5-6`, `claude-opus-5-5`, `claude-opus-5`, `claude-opus-4-8`, `claude-opus-4-7`, `claude-opus-4-6`, `claude-opus-4-5-20251101`
- Sonnet: `claude-sonnet-5-6`, `claude-sonnet-5-5`, `claude-sonnet-5`, `claude-sonnet-4-6`
- Haiku: `claude-haiku-5-5`, `claude-haiku-4-5-20251001`